Use case, performance requirements and budget are the criteria for choosing a Claude model in one claude.com webinar aimed at production work on Azure. The same session shows how to get models deployed and authenticated quickly with Microsoft Foundry and Microsoft Azure. Both lessons belong to the on-demand webinar titled "Claude in Microsoft Foundry: Building agents for production".